# Decision guide: which Claude Desktop key narrows web access, plugins or tool search

Each case starts from what an administrator wants and names the managed configuration key, together with the Claude Desktop release that established the behavior.

**You want web search or web fetch off in only part of the app.** Use `disabledBuiltinTools`. As of v19.9903.0 (2026-12-10), the `WebSearch` and `WebFetch` entries could be written as objects with two fields, `tool` and `surfaces`. The scope is either Code only or everything other than Code.

**You want Claude's memory off outside Code.** Stay with `disabledBuiltinTools` and add the entry `mcp__memory`, which came in the same release.

**You want a list of domains blocked in the built-in browser.** Fill in `builtinBrowserBlockedDomains`. Release v19.9903.0 extended it so that the list also applied where `builtinBrowserDefaultDomainPolicy` is set to `block`.

**You want a plugin marketplace to track its newest version.** Look at its entry in `allowedPluginMarketplaces`. Two releases removed the need for a commit SHA:

- v18.57950.1 (2026-12-08) did so for a marketplace in a private repository that has a credential and installs automatically.
- v19.9903.0 did so for automatic entries on your own server and for four of Anthropic's marketplaces.

In both cases the marketplace followed the newest version.

**You want one of those marketplaces not to install.** Give its `installationPreference` the value `available`.

**You run a gateway and want no tool search.** Write `toolSearchEnabled` as `false`. Omitting the key is not enough on most gateways, because v18.57950.1 turned tool search on for them when the key is unset.